Matching Docker objects to a session takes two lookups on a Docker Compose install of self-hosted Claude Managed Agents. For the volume, run `docker system df -v` and read the names, which follow the form `<project>-ws-<session-id>`. With the ID from that name, list the session's container by running `docker ps --filter label=cma-server.session=<session-id>`. Stopping this container with `docker stop` is also a removal, so it doesn't remain afterward as a stopped container.